**One shared constant for several clouds**

A restaurant-ordering vendor ships the same Claude assistant to customers on the Claude API, Claude Platform on AWS and Microsoft Foundry. The assistant reads menus from a remote tool server, and its shared library holds a single beta header value, currently `mcp-client-2026-09-15`. The developer wants one constant that suits every deployment.

That header belongs to the MCP connector, Claude's beta feature for calling remote Model Context Protocol servers from the Messages API. The accepted values depend on the platform. On Claude Platform on AWS and Microsoft Foundry, requests using the connector require `mcp-client-2026-11-21` or `mcp-client-2025-11-20`, and `mcp-client-2026-09-15` is not listed for either.

The Claude API lists all three values, as does Claude Models on Google Cloud (Anthropic managed). Setting the constant to `mcp-client-2026-11-21` or `mcp-client-2025-11-20` therefore covers all of the vendor's deployments.